Jotform Sign, a plugin for Claude, sends documents out for electronic signature. Its marketplace listing describes these e-signatures as secure and legally binding, and states that documents can be signed and completed from any device. The listing also says that sending documents this way streamlines approvals. These descriptions are the listing's own claims about the plugin.